Tomasz maintains a web app and wants a sandboxed build to write anywhere in his project folder while being unable to open one settings file inside it. He also wonders whether that block will linger after the build is finished.

With Anthropic Sandbox Runtime (srt) on Windows, where support is in alpha, the arrangement works: a read-denied file inside an `allowWrite` root is fine. He lists the project under `filesystem.allowWrite` and the file under `filesystem.denyRead`.

The block does not linger. Denies that come from `denyRead` or `credentials.files` belong to the session that asked for them. The Windows binary `srt-win` writes them, from its record, on every granted path they cover when it is handed the deny, and they are released when the session ends. They are never recorded with the profile read grant, the standing grant that lets sandboxed commands read parts of the user profile.